"Improve iteratively" is the guideline that fine-tuning Claude for legal summarization does not end after one round. Fine-tuning, currently limited to Amazon Bedrock, trains Claude on a custom dataset, and that dataset can keep growing. As Claude continues to generate summaries, you add new examples where it underperformed, which refines its capabilities further. Over time this continuous feedback loop results in a model highly specialized for your legal summarization tasks.